**So batches just wait forever until our key vault is back?**

A colleague said the Message Batches API makes key outages a non-issue. That sounds too good, honestly.

**Answer:** Your colleague is half right. If a Claude Platform workspace is encrypted with a customer-managed key (CMEK), a key you keep in your own key management service, and that service can't be reached, the Message Batches API retries the requests for you. No manual retry is needed.

The retrying has an end point, though. It continues until your key is available again or the batch expires, so restore access to the service before expiry. This applies to an unreachable service only: requests that failed while a key was revoked or disabled aren't retried. CMEK is available through Enterprise Frontier Safeguards, in beta, or Enterprise Data Controls.